Starting the C# weather server from the Model Context Protocol (MCP) quickstart takes a new console application, and there are two ways to get one. Visual Studio users can let the project wizard create it. From a terminal on Windows, macOS or Linux, the same three steps apply: make a folder named `weather`, move into it, and run `dotnet new console`. Editing can then continue in Rider, Visual Studio or another preferred IDE.

```bash
# Create a new directory for the project
mkdir weather
cd weather
# Initialize a new C# project
dotnet new console
```